Among the gotchas for Anthropic's outreach-composer skill (Small Business plugin) is the empty follow-up. A line such as "Just bumping this to the top of your inbox" tells the recipient that the sender has nothing to add but wants attention anyway. According to the skill, such messages convert poorly and cost goodwill. Its rule is: "Every touch earns its place or it does not go." One way a follow-up earns its place is by adding a relevant result that the earlier message did not mention.